A developer named Hana wants a quick trial on her workstation. She has set the required certificate authority path in `SELF_HOSTED_AGENT_PROXY_CA_FILE`, put the Agent Proxy key in its default place, and left everything else alone, yet Claude Code's self-hosted Agent Proxy won't come up.

The default address is the cause. The Agent Proxy's listener needs TLS unless it is on a loopback IP address, and the default `:8080` listens on every interface. With the defaults alone, the proxy therefore doesn't start.

For a local trial, Hana binds the listener to loopback:

```bash
export SELF_HOSTED_AGENT_PROXY_LISTEN_ADDR=127.0.0.1:8080
claude self-hosted-agent-proxy run
```

To listen on any other address later, she sets up TLS in exactly one way: both `SELF_HOSTED_AGENT_PROXY_TLS_CERT_FILE` and `SELF_HOSTED_AGENT_PROXY_TLS_KEY_FILE` at the listener, or `SELF_HOSTED_AGENT_PROXY_TLS_TERMINATED_IN_FRONT` set to `true` behind a TLS terminator.